An offboarding check at a property-management software firm keeps failing. It revokes Claude's write access to `acme/tenant-portal`, reads the lists back, and finds the repository still there, now under read-only.

Someone gave that repository both write and read-only access in claude.ai, which a person can do for a Claude Tag Bundle (the unit that grants Claude access in Slack channels or workspaces). While write access existed, reads showed the repository only in `repositories`. Taking it out of that list alone revealed it in `read_only_repositories`. With Update Bundle Repositories in the Claude Tag API (beta, Claude Enterprise organizations only), both kinds of access end when one request sends both lists without the repository:

```json
{
  "repositories": ["acme/maintenance"],
  "read_only_repositories": ["acme/handbook"]
}
```